**"Comments are waiting on Artifact" instead of a reply**

*I sent Claude a comment on my Claude Code artifact and got a notice in the terminal rather than an answer. I'm not in plan mode. Why?*

Your permission mode requires approval for posting the reply. In a mode that lets Claude post without asking, Claude reads the thread and responds by itself. Outside plan mode, when posting would need your approval, Claude Code shows `Comments are waiting on Artifact: <name>` and then asks twice: once to read the thread, and once more to post the reply.

A later comment may not bring up the notice. When that happens, ask Claude to read the comment and reply. Automatic replies to artifact comments need Claude Code v2.1.228 or later.